**I'm a beginner following an older tutorial that sets `temperature`, `top_p` and `top_k`. I want to use Claude Haiku 5.5. Which of these should stay?**

None of the three. They are called sampling parameters, and Messages API requests to Claude Haiku 5.5 should leave all of them out. Delete the fields from the request instead of looking for new values. The advice is the same whichever earlier Haiku model your tutorial targeted, whether Claude Haiku 4.5, Claude Haiku 3.5 or Claude Haiku 3. A request without them looks like this:

```json
{
  "model": "claude-haiku-5-5",
  "max_tokens": 16000,
  "messages": [{ "role": "user", "content": "..." }]
}
```

If the tutorial wraps the call in a helper function, check that the helper doesn't add the fields back as defaults.